Which saved prompt should a resumed chat get? A novel-outlining tool stores every revision of its instructions, and a developer proposes loading the one that was live when the author first opened the project, since that seems the most faithful.

Preserved thinking on the Claude API points to a different version. A `thinking` block stays valid only while the conversation before it is unchanged. If the chat has since run successfully under a later revision, its newest thinking was produced after that later `system` and `tools`, and going back to an earlier version makes that thinking invalid.

The tool should save, per conversation, the `system` and `tools` of the last successful request and keep sending those. Exceptions remain: a safety change arrives as an appended `tool_removal` block or system message, and a secret, injected text or personal data that must be deleted is removed, along with all thinking blocks.